Jamal is launching a line of hot sauces and has no designer. He can't tell from words like "bold" or "artisanal" what his label would look like, and a developer friend offers to run a sample app that shows him each choice.

That app is the AskUserQuestion HTML previews demo, a TypeScript example for the Claude Agent SDK in anthropics/claude-agent-sdk-demos. It is a branding assistant. Jamal asks it to help brand a new product, and Claude walks him through decisions one at a time, including color palette, typography and vibe. Options appear as live HTML mockups such as sample UI, color swatches and type specimens. He clicks a card to pick one, or types his own answer if none fit.

The demo is one-shot: one prompt goes in, Claude asks its clarifying questions, presents a final plan and ends. Jamal can't keep refining the plan in that run.